Chat and Cowork unified changes which product a user's activity is attributed to in the Claude Enterprise Analytics API. When someone starts using this experience, which puts Cowork's features in claude.ai chat, their usage moves out of the chat and Cowork figures and into the unified figures. Usage from days before they started stays under chat or Cowork. Organization-wide figures, such as total token usage, total cost, and overall active user counts, do not change.